A travel blogger is writing up Claude plugins and has already noted one plugin's flight and hotel tools. She wants to know what else it offers, especially for looking after alerts that are already running.

The plugin is SlickTrip, and its Claude marketplace listing names five watch tools:

- `check_my_watches`
- `watch_list`
- `watch_details`
- `watch_change`
- `watch_stop`

Three more tools appear in the same list: `explore_destinations`, `find_places` and `recent_deals`.

The listing gives tool names without individual descriptions, so the blogger can quote the names and take the features from the listing's prose. It says that users can ask what they are tracking at any time, change an alert's price bar or channel, stop an alert, or share a trip as a link.